Some sign-in providers accept an OAuth redirect only when it arrives on a port or host that has been registered with them. Claude for Government addressed this for connectors in release 2026.10.14.2, with two additions that the Compliance API also records. Under Config > Integrations, a connector that uses the **OAuth (pre-registered app)** option can be given a **Callback port** and a **Callback host**.